# How to complete "Mapping Your Current AI Use"

"Mapping Your Current AI Use" is the opening exercise of AI Capabilities and Limitations, a Claude Academy course. All the exercises that come after it build on the list you make here.

**Step 1: Write down 4–6 tasks.** Choose things you actually used AI for during the last two weeks. If you haven't used AI much yet, write down tasks you would like to use it for instead.

**Step 2: Make each entry specific.** An entry like "drafted a client email explaining a project delay" tells you something about the work. An entry that reads only "Writing" does not.

**Step 3: Add one line about the result.** Beside each task, record whether the output landed on the first try or whether you had to rework it before you could use it. A quick gut check is enough, so don't overthink it.

**Step 4: Ask an assistant what could fail.** Share the list with Claude, or with any AI assistant, and put this question to it:

> For each of these tasks, what's one way this could go wrong if I'm not paying attention?

**Step 5: Compare the answer with your experience.** The reply names failure modes, meaning ways each task could go wrong. Check whether you recognize them. When they don't feel relatable, push back:

> That doesn't match my experience. Here's what actually went wrong...

**Step 6: Keep the list.** You come back to it in every lesson of the course.